When a team audits its Amazon Bedrock code for the Anthropic SDK's move to API version `2026-10-21`, the Boto3 scripts that call `InvokeModel` fall outside that change. The new default belongs to the latest Anthropic SDK and is not applied to `InvokeModel` requests made through Boto3 or another AWS SDK. In those requests to Claude on the `bedrock-runtime` endpoint, the version is whatever the team wrote into the request body itself, under the field named `anthropic_version`.